`description`, `author`, and `version` are fields in `plugin.json` that Claude plugin directory validation expects to be set. Leaving any of them unset produces only a warning, so the plugin can still be submitted. The plugin's name should be settled before submitting, and `version` should be raised with every release. A manifest with the fields filled in looks like this:

```json
{
  "name": "acme-weather",
  "description": "Weather lookups from Acme",
  "author": { "name": "Acme" },
  "version": "1.0.0"
}
```